# Decision guide: which logs verify your MCP tunnel, and when to remove it

A Claude Enterprise MCP tunnel is verified by a test tool call: a member uses a connector's tool through Claude in claude.ai, and an engineer looks for a `request completed` line in the log of `mcp-proxy`, the tunnel stack's proxy. Where you look and when you stop depend on how the tunnel is deployed.

| Situation | Log to read | Stop when |
| --- | --- | --- |
| One Docker Compose install | That install's `mcp-proxy` log | The call's line shows `200` or `202` |
| Another install of an existing tunnel | The `mcp-proxy` log of the install you just added | That install itself logs `request completed` with `200` or `202` |
| Several clusters or hosts | The log on each cluster or host | Every one has a new line |
| Several clusters or hosts, with a procedure that names an install | The log of the named install | That install passes the test |

The second and third cases can take more than one tool call. Ask the member to repeat the call until the stopping condition holds.

**If the result is a failure:** a missing line for the call, or a status other than `200` or `202`, leaves the tunnel unverified. A `401` recorded before sign-in doesn't count as a failure. Respond by finding where the request failed.

**If you're considering removal:** remove the tunnel only once you no longer need it. A failed test calls for diagnosis, and it isn't a reason to remove a tunnel that your organization still needs.